Priya is starting an internal dashboard at a logistics firm and wants a chart of how many tokens her company's Claude API calls consume each day. A colleague's old script already pulls such numbers, and she is tempted to copy it.

That script calls Get Messages Usage Report, `GET /v1/organizations/usage_report/messages`, which reports an organization's Messages API usage aggregated into time buckets, meaning fixed intervals such as one day. The endpoint is marked Legacy because it belongs to the legacy Usage and Cost API.

Since Priya's dashboard is a new integration, she should build it on `GET /v1/organizations/analytics/usage` in the Usage and Cost Analytics API instead. Her colleague's script is an existing integration, and Anthropic provides a guide titled "Migrate from the Usage and Cost API" for moving it over.